To look at a whole batch of tool calls together, after the last one resolves but ahead of the next model request, a TypeScript Agent SDK application uses the `PostToolBatch` hook. It runs once per batch. The calls arrive in `tool_calls` on `PostToolBatchHookInput` as `PostToolBatchToolCall` objects, where `tool_name`, `tool_input` and `tool_use_id` are always set and `tool_response` is optional. The helper below narrows `HookInput`, the union of all hook input types, and lists the calls.

```typescript
function listBatch(input: HookInput) {
  if (input.hook_event_name !== "PostToolBatch") return;
  for (const call of input.tool_calls) {
    console.log(call.tool_name, call.tool_use_id);
  }
}
```